# How MCP servers and hooks gained new ways to interact with Claude Code

An MCP server is an external program that Claude Code connects to through the Model Context Protocol. A hook is user-configured logic that runs when a named event occurs in a session. Three releases in March 2026 extended both mechanisms.

**Servers that ask.** Claude Code 2.1.76 (March 14, 2026) added MCP elicitation. With it, a server in the middle of a task could request structured input from the user, and Claude Code presented the request as an interactive dialog containing form fields or a browser URL. Two hooks arrived with the feature, `Elicitation` and `ElicitationResult`, for intercepting and overriding responses before they were sent back to the server.

**Servers that push.** Version 2.1.80 (March 19, 2026) introduced the `--channels` flag as a research preview. It allowed MCP servers to push messages into a session. Elicitation therefore suits a server that needs an answer, while channels suit a server that has something to deliver. A later release, 2.1.83 (March 25, 2026), disabled `AskUserQuestion` and the plan-mode tools while `--channels` is active.

**Events that hooks can follow.** Two lifecycle events were added in the same period:

| Hook | Fires | Added in |
|---|---|---|
| `PostCompact` | after compaction of the conversation completes | 2.1.76 (March 14, 2026) |
| `StopFailure` | when a turn ends because of an API error, such as a rate limit or an authentication failure | 2.1.78 (March 17, 2026) |

Running `claude --version` shows whether an installation is recent enough for each of these features.